Aiwyn Tax, the Claude marketplace plugin for federal and state tax estimates, provides nine tools. Its listing gives their names in this order:

```
check_tax
calculate_tax
tax_years
tax_jurisdictions
tax_namespace_schema
tax_namespaces
tax_simple_return
generate_tax_pdf_tool
generate_uuid_v5
```

Five of the names begin with `tax_` and two begin with `generate_`. The remaining two are `check_tax` and `calculate_tax`, which open the list.